**Denying tool calls instead of prompting (TypeScript Agent SDK)**

When a tool call needs a permission prompt, the TypeScript Agent SDK by default routes it to the host: either the `canUseTool` callback or the MCP tool whose name is in `permissionPromptToolName`. An application that wants nobody asked can have every such call denied. On Claude Code v2.1.259 or later, that choice is made by changing one `query()` option from `'host'` to `'none'`, and the option is `permissionPrompts`.

```typescript
import { query } from "@anthropic-ai/claude-agent-sdk";

for await (const message of query({
  prompt: "Hello",
  options: { permissionPrompts: "none" },
})) {
  console.log(message);
}
```